While reviewing a teammate's script, Henrik noticed two versions of the call that fetches permission groups from their insurance firm's Claude Enterprise organization. One sent a header with a date in it and the other sent none, and he wondered which one was wrong.

Both forms are allowed. The Claude API's List RBAC Groups endpoint, `GET /v1/organizations/rbac_groups`, accepts a header named `anthropic-version`, and that header is an optional string. Anthropic's example request for the endpoint includes it with the value `2026-10-21`:

```bash
curl https://api.anthropic.com/v1/organizations/rbac_groups \
    -H 'anthropic-version: 2026-10-21' \
    -H "Authorization: Bearer $ANTHROPIC_API_KEY"
```

Henrik chose to make both calls match that example by sending `anthropic-version: 2026-10-21`, which keeps the script consistent. The call lists the RBAC Groups in the tenant, and the RBAC Groups API is limited to Claude Enterprise organizations.